**Q: I sell on Amazon and keep hearing that Claude can hook up to my seller account. Is that a real thing, and is it finished?**

It exists, and it is currently in beta. The plugin is called Amazon Selling Partner, and it is listed on the Claude marketplace. It connects an Amazon Seller Central account to Claude. According to its marketplace listing, once the account is connected you can ask Claude about your sales, inventory and listing performance, and you review and approve every action. The plugin comes with skills for jobs such as inbound shipments and month-end reconciliation, along with three slash commands: `/sp-fix-listing`, `/sp-sales-drop` and `/sp-stockout-check`.